**`max_tokens` on current Claude models**

The `max_tokens` parameter limits how many tokens a single Claude API response can contain. Current models (Claude Opus 5.5, Claude Sonnet 5.5, Claude Fable 5.1 and Claude Haiku 5.5) accept values up to 128K output tokens. That is far above the `max_tokens=4096` used with legacy Claude Haiku 4.5 in the Claude Cookbook notebook "Sampling responses from Claude beyond the max tokens limit", published May 8, 2024. With the larger allowance, one request usually suffices for a long response.